"Why can't someone just add a paragraph to the spec?" asks Lena, who contributes to an open-source SDK on weekends. She expected that delivering structured agent instructions over the Model Context Protocol (MCP) would be a single small edit, and she is surprised that a whole group exists for it.

The Skills Over MCP Working Group exists because solutions for agent skills (rich, structured instructions for agent workflows) reach into four areas: the protocol spec, the registry schema, SDK implementations, and client behavior. A spec edit alone would address only the first. For that reason the group produces three kinds of output: specification extensions, reference implementations, and coordination artifacts. Lena's SDK work falls in one of the four areas affected, so the group's reference implementations, which include SDK components, are the output closest to her own code.